**Error `tool_result` at run time, better `description` at development time**

An error `tool_result`, marked with `"is_error": true`, is the reply to an invalid tool call in the Claude Messages API. It states what was wrong, and Claude can then try the call again with corrections. Such calls usually happen because Claude did not have enough information to use the tool, so during development, make the `description` values in your tool definitions more detailed.

```json
{
  "type": "tool_result",
  "tool_use_id": "toolu_01A09q90qw90lq917835lq9",
  "content": "The required parameter ticker is missing.",
  "is_error": true
}
```